**Telling apart errors that carry no data (Rust SDK)**

To recognize an error code that has no data attached, such as the already-member error, Rust code should match on `error_code()`, which yields a variant like `ErrorCode::AlreadyMember`. Calling `details()` won't distinguish these codes, because it gives `ErrorDetails::Unknown` for them. This behavior dates from version 0.2.0 (2026-12-16) of the Anthropic SDK for Rust, whose breaking change deleted types like `AlreadyMemberErrorDetails` along with the matching variants of `ErrorDetails`.